Prefilling, which means writing the start of the `Assistant` turn so that Claude continues in a chosen format, is limited by model. Claude 4.6 and later models do not support it. Claude Mythos Preview does not support it either. A developer targeting any of these models through the Claude API controls the format with structured outputs, where the model supports that feature, or with system prompt instructions.